**Fixing a slow hook that blocks Claude Code from starting**

Speeding a hook up, reducing the `timeout` value on a non-async hook, and deleting the hook are the three remedies when hooks keep Claude Code from starting under the VS Code extension or an Agent SDK application. Checking each hook's running time comes before picking a remedy. They apply when the `Subprocess initialization did not complete within` error, or its VS Code conversation equivalent, says that `SessionStart` or `Setup` hooks hadn't finished.